**Q: My understanding is that the MCP SDK v1-to-v2 codemod only swaps import paths, and I'll have to redo tool registration by hand. Is that right?**

No, it covers more than imports. According to the mcp-builder skill's Node/TypeScript SDK v2 guide in anthropics/skills, `@modelcontextprotocol/codemod` rewrites four things when moving a server to v2 of the MCP TypeScript SDK: imports, `package.json`, registration calls, and handler context access. Handler context access is how a handler reaches values such as its signal, which is `extra.signal` in v1 and `ctx.mcpReq.signal` in v2.

Some work remains afterward. Check that `zod` ends up at `^4.2.0` or later, then run your formatter and your tests. The full migration guide is at `https://ts.sdk.modelcontextprotocol.io/v2/migration/upgrade-to-v2.md`.